**Why an Admin can't find the plugin settings**

A person listed as Admin in a Claude organization's members list may look for the plugin settings in Organization settings and not find them, because that role doesn't include them. On both Team and Enterprise plans, managing the organization's plugins for claude.ai and Cowork falls to Owners and Primary Owners. An Enterprise custom role with the Libraries permission is the other route to these settings.